A lender's analyst has the three main statements entered, but his model also has a tab showing when each loan comes due and another for equipment depreciation. The face of the balance sheet gives him only totals.

That detail comes from the Notes to Financial Statements, according to Step 5 of the SEC Filings Data Extraction Reference in the 3-statement-model skill of Anthropic's anthropics/financial-services repository. It names four notes for building schedules. The Debt note gives the maturity schedule, interest rates and covenants. The Property, Plant & Equipment note gives gross PP&E, accumulated depreciation and useful lives. The Revenue note gives segment breakdowns and geographic splits. The Leases note separates operating from finance lease obligations.

For his two tabs, he takes the maturity schedule from the Debt note and the useful lives from the Property, Plant & Equipment note.